**Keeping the tool list and static prompt byte-stable**

To keep cache hits, a commerce agent should sort any set or dict before writing it into a prompt or schema, read feature flags once at construction so that `tools[]` holds the same tools on every request, and build its static text and tools in the constructor, not inside the turn. The anthropics/commerce-agents reference agents build both once per process in `ShoppingAgent.__init__` and `MerchantAgent.__init__`. Doing the opposite of any of the three is listed as a cause of cache misses in the commerce-prompt-caching skill.